The Databricks Genie connector, which exposes Databricks Genie to Claude over MCP, offers an interactive View in certain clients. The View appears inline and shows three things: Genie's progress, its visualizations and its results. One condition applies according to the Claude marketplace listing, which is that the View is rendered by clients that support MCP Apps.